Minutes may be all the notice you get before old session files disappear from a self-hosted Claude Managed Agents deployment that was rolled back. The cause is the return of idle cleanup, the feature that removes `/workspace` files from sessions left idle for a set period. A session untouched for nine days while cleanup was off is already beyond a 7-day limit on the day you reapply it, because those disabled days are counted as idle. Save the files you care about ahead of that change.